**Searching a shared Outlook mailbox from Claude**

A person with delegate access to a shared mailbox, whether full access or delegation of particular folders, can search it from Claude without extra setup. Standard Microsoft Entra admin consent and the existing Microsoft 365 delegation are enough, because Claude's Microsoft 365 connector requests Mail.Read.Shared. Other Outlook reading needs map to their own delegated permissions, which apply per user: seeing how folders are organized uses MailboxFolder.Read, reading mailbox items uses MailboxItem.Read, and learning a setting like the user's timezone uses MailboxSettings.Read.